Editing a generated classroom resource, adding activities, and printing it or exporting it to a favorite tool are the later steps of a workflow that begins with a request to Claude. The user states what is needed and watches as the resource is produced. The Claude marketplace plugin that does the generating is Diffit, whose listing says, "Just ask Claude for what you need, and Diffit generates it while you watch." The follow-up steps happen once the user opens the resource in Diffit.